**Letting Claude's cloud browser sign in on repeat visits**

When a browser task takes Claude back to a site that needs an account, the cloud browser can handle the sign-in, provided the user stored the login on an earlier visit. Saving it once is enough for later visits. Anthropic introduced this capability in beta for individual accounts, in a Claude changelog entry dated Dec 18, 2026. The title of that entry, and the name of the feature, is "Saved logins for Claude's browser tasks."